At the close of each growing season, an allotment-planning app tidies away what its garden assistant accumulated: uploaded plot maps, stored notes about each bed, and the revision history of those notes. The developer hoped to shelve all of it with one archiving loop, but editor autocomplete offers no such method for these objects.

The methods are absent by design of the API. Session Resources, Files, Skills and Memories are `delete`-only and have no `archive`. In Claude Managed Agents (beta), the Python calls include `client.beta.sessions.resources.delete` and `client.beta.memory_stores.memories.delete`. The Files and Skills APIs are out of beta and need no beta header.

The revision history is different again. Memory Versions support neither `delete` nor `archive`, only `redact`, through `client.beta.memory_stores.memory_versions.redact`. A Memory Store as a whole does have both `archive` and `delete`, so he can archive the store itself.